**Q: I assumed Claude's usage data only comes as daily totals that I'd have to sort myself. I need a leaderboard of expensive API keys plus a fine-grained chart. True?**

Neither assumption holds for the Usage and Cost Analytics API, which is in beta. Ranking is built in: results can be ordered by tokens, by requests or by cost. That answers "which API keys spend the most this month?" directly. The `api_key_id` dimension applies only to Claude Console organizations.

Daily is also just one of three granularities. The optional `time_bucket_width` parameter splits results into per-minute (`1m`), hourly (`1h`) or daily (`1d`) UTC buckets for dashboards and finance reports. For a chart, also set `order_by=time` so that rows arrive one bucket after another. Buckets with no usage or cost produce no rows.